**Which API do saved agent definitions belong to?**

*I heard Claude lets you define an agent once and reference it by ID in each session. What's that called, and where can I use it?*

You're describing agent configurations, which are part of Claude Managed Agents and are provided through the Managed Agents API. That API is available in Beta on four platforms:

- Claude API
- Amazon Bedrock
- Claude Platform on AWS
- Claude Models on Google Cloud (Anthropic managed)

The status is Beta on each one, and the required beta header is `managed-agents-2026-04-01`. One caution if you choose Amazon Bedrock: some parts of defining an agent work differently there, so check the Claude Managed Agents for Amazon Bedrock guidance before you build.